**Wrap, serialize, flag**

Three moves turn unparseable tool input from Claude's fine-grained tool streaming into a proper error reply. Wrap the raw text in an object under one key, serialize that object to a string, and mark the reply as an error. Strict tool calls whose blocks stay open are outside this pattern and are dropped from the next request. In Python, with `raw_input` holding the bad text, the outcome is a `tool_result` block whose `content` is the serialized `INVALID_JSON` wrapper and whose `is_error` is true:

```python
import json

result_block = {
    "type": "tool_result",
    "tool_use_id": "toolu_01A09q90qw90lq917835lq9",
    "is_error": True,
    "content": json.dumps({"INVALID_JSON": raw_input}),
}
```